Data that a Ruby program already holds can be uploaded to the Claude API directly, either as raw contents or as a `StringIO`. For a file on disk that is large, or whose name should travel with the upload, a `Pathname` is the better fit in the Anthropic Ruby SDK. Each form goes in the `file:` parameter of `anthropic.files.upload`, and the metadata that comes back exposes `id`.

```ruby
require "pathname"
require "stringio"

anthropic = Anthropic::Client.new

from_contents = anthropic.files.upload(file: File.read("/path/to/file"))
from_string_io = anthropic.files.upload(file: StringIO.new("some text"))
from_path = anthropic.files.upload(file: Pathname("/path/to/file"))

puts(from_path.id)
```